Conversations with Claude Code customers repeatedly showed Anthropic that there was a lot of variance in how people manage their sessions, particularly after the update to 1 million context. Those conversations informed a new slash command meant to help users understand their Claude Code usage:

```
/usage
```

Anthropic announced the command's release in a guide dated April 15, 2026, written by Thariq Shihipar, a member of its technical staff working on Claude Code. The guide's title is "Using Claude Code: session management and 1M context".